**Architecture notes: how deployment choices affect risk detection in self-hosted Managed Agents**

Several decisions made while laying out a self-hosted Claude Managed Agents server determine whether risk detection works. Risk detection is the feature that checks agent sessions, flags risky ones in the console, and sends email about them.

| Choice | Effect on risk detection | What you see |
| --- | --- | --- |
| Your own authorization service | Off | The feature isn't in the console |
| Several tenants, or rejecting calls with no workspace | Off | Startup log has `risk_detection.serve stays off` |
| `inference.provider` is `gateway` | Checks are stopped | "Last check couldn't start", or **Failed** |
| A proxy that drops the features request or its header | Hidden | The feature isn't in the console |
| No `console.url` | Emails are incomplete | Emails have no link to the console |

The first two rows switch the feature off outright, so a design that includes either one should not count on risk detection.

With the `gateway` provider, the server's setup stops the check. Which message appears depends on history: **Failed** replaces "Last check couldn't start" if an earlier check completed, and its tooltip can say that the server's setup stopped the check. The reason is in the server log either way.

The last two rows are configuration repairs. Every proxy between the caller and the server must pass `/cma-server/console/features` along with the caller's `Authorization` header, so a chain of two proxies means checking both. For emails that lack a console link, set `console.url` and apply the change.